**Our Claude Code hook posts to an internal endpoint. With `"onFailure": "block"`, what does Claude Code treat as that HTTP hook failing?**

An `http` hook receives the event's JSON as a POST body. These HTTP outcomes count as failures:

- The connection fails.
- The response status is outside the 2xx range.
- The status is 2xx, but the body is neither empty nor a JSON object.

The last case means a successful status code isn't enough. An endpoint that answers 200 with the plain text `ok` has failed, so return an empty body or a JSON object. The general failure rules apply as well: reaching the hook's `timeout`, or returning JSON that can't be parsed or fails schema validation. The `onFailure` field requires Claude Code v2.1.295 or later.